A real-estate agency connected its listing assistant to several large tool servers and switched on everything they offer, though the assistant uses only search and calendar booking. After upgrading from 0.18.0, costs rise and some long sessions end abruptly.

In self-hosted Claude Managed Agents 0.20.0, MCP tools, the tools supplied by connected MCP servers, can cost more. Each model request can carry up to 256 KiB more of their input schemas, which describe the arguments each tool accepts. That extra material takes room in the context window, and a request that overflows the context window ends the session.

The remedy is to enable only the MCP tools that an agent needs. For the listing assistant, that means keeping search and booking and disabling the rest. Doing this audit before the maintenance window reduces both the added spend and the risk of overflow.